`ant apply` covers six kinds of Claude Platform resources as version-controlled files: agents, environments, skills, memory stores, vaults and deployments. The command is part of `ant`, the Anthropic CLI, and it is the recommended way to keep these resources in version control. File layout is defined per resource kind, so each of the six has a layout of its own.

```
ant apply
```